# Design note: scheduled deployments across platforms

Scheduled deployments belong to Claude Managed Agents and let an agent start sessions on a cron schedule. They are offered on three platforms: the Claude API, Claude Platform on AWS, and Claude Models on Google Cloud (Anthropic managed). This note separates what the platforms share from two behaviors that are specific to one of them.

## Shared properties

The feature has beta status on every model, and requests need the `managed-agents-2026-04-01` beta header.

Managed Agents is not eligible for zero data retention (ZDR). The single exception is self-hosted Managed Agents under Legacy ZDR. Sessions are stateful resources, and their transcripts remain until you delete them. HIPAA eligibility is also absent, for every Managed Agents sub-feature. The endpoints covered are `/v1/agents`, `/v1/sessions` and `/v1/environments`.

## Google Cloud: access removal does not end the schedule

On Claude Models on Google Cloud (Anthropic managed), a deployment continues to run after its creator loses Google Cloud access. A process for removing access therefore needs its own step for any deployment that should stop: pause it, or archive it if it will never be needed again.

## AWS: a retired model does not pause the deployment

On Claude Platform on AWS, a deployment whose model has been retired stays active. Each scheduled trigger records a deployment run, the log entry for one attempt, with `session_creation_rejected_error`. This repeats until two things are done: the agent is updated, and the deployment is moved to the agent's latest version. Monitoring on AWS should therefore watch failed runs, because an active deployment may be producing no sessions.